**Two dates, two outcomes for a session added to a project late**

Consider a session that ran for a while and then joined a project whose ID starts with `claude_proj_`. If the earlier usage dates from before December 15, 2026 (UTC), a report by project can show it under the project the session had at the last calculation of the data. If it dates from that day or later, it remains in the rows with no project. A project ID without the `claude_proj_` prefix also leaves it in those rows. This is how Claude Platform's beta Usage and Cost Analytics API (`analytics-usage-cost-2026-08-24`) treats unassigned usage.